**Q: My manager said "just use Haiku" for pulling vendor names and totals out of a huge stream of invoices. Which Haiku, and is it a sensible pick?**

Take "Haiku" to mean Claude Haiku 5.5. It is the current Haiku, the default when no version is named, and the successor to Claude Haiku 4.5.

The pick suits your job. Claude Haiku 5.5 is Anthropic's fast, low-cost model for high-volume, latency-sensitive work, and extraction like yours is one of its typical uses. The others are classification, routing (deciding where a request should go) and sub-agent tasks, where a larger agent hands off smaller pieces of work. If you start from sample code written for Claude Haiku 4.5, review it first, since some request features that worked there return a 400 on Claude Haiku 5.5.